Lucía's Rust assistant for a farm cooperative calls a soil-sensor tool that promises results in a fixed shape. She has been writing field-by-field checks for each tool and wants one general way to confirm that a result matches what the tool said it would return.

The tool lives on a Model Context Protocol (MCP) server, and an MCP tool can declare an `outputSchema` describing its structured results. The Rust version of the tutorial "Build an MCP client" (docs version 2026-07-28) validates structured tool results against that declared schema with the `jsonschema` crate, because `rmcp`, the Rust MCP SDK, does not validate results.

```toml
jsonschema = "0.59"
```

```rust
use jsonschema::Validator;
```

The client keeps one compiled validator per tool that declares an `outputSchema`, stored by tool name in the field `output_schemas: HashMap<String, Validator>`.